A sales analyst named Bram was arrowing through a quarterly report in Claude Docs, started typing a sentence, and watched his revenue chart vanish.

The chart was selected. In Claude Docs, moving the cursor onto an image, video or chart with the arrow keys selects it as one object, and typing while an object is selected replaces it. Pressing Cmd+Z on a Mac or Ctrl+Z on Windows brings the chart back.

Selecting an object this way is also how a keyboard user gets to its controls. With the image, video or chart selected, Cmd+F6 (Ctrl+F6 on Windows) moves to its buttons, and Escape goes back to the text. Before typing near an object, Bram should check that the cursor has moved past it and isn't selecting it.